How often an employee is sent back to the sign-in screen in Claude for Intune, Anthropic's managed iOS app for Enterprise plans, determines the response. Once means retrying on a stable connection. Every time means an admin must look at the Microsoft Intune or Microsoft Entra configuration for two problems: no app-protection policy covering the employee, and admin consent not granted. Resolving either may expose the other, so both need checking. The error text in this situation reads "Couldn't sign in with Microsoft. Something went wrong."